**Zoom Team Chat `mention_group` scopes**

`team_chat:write:mention_group` is the Zoom granular OAuth scope for creating a channel mention group in Team Chat. Its counterpart `team_chat:delete:mention_group` is for deleting one, and `team_chat:read:mention_group` serves two endpoints, "List channel mention groups" and "List the members of a mention group". Each of the three also has an `:admin` variant. They are listed in the granular scopes reference that ships with the partner-built Zoom plugin for Claude in anthropics/knowledge-work-plugins.